**Q: Two questions on Claude Code. If one entry in our remote-managed settings is invalid, do we lose every policy? And is the "CLAUDE.md is too long" warning a fixed limit?**

The answer to both is no, as of Claude Code 2.1.169. Before that release, an invalid entry caused the whole remote-managed settings payload to be dropped silently. Version 2.1.169 changed this so that the remaining valid policies are applied and the validation error is surfaced, which lets you see what needs fixing. The same release changed the threshold for the "CLAUDE.md is too long" warning so that it scales with the model's context window rather than staying the same for every model.